`.with_raw_response.` calls mark the boundary of the raw-response edits in the `anthropic` Python SDK upgrade from 0.x to 1.x. An edit belongs only on a value that demonstrably comes from such a call, traced through variables, return values and fixtures. `.parse()` or `.text` on an unrelated object is left alone, and an expression that is already awaited does not get a second `await`. Code that uses `.with_streaming_response` is unchanged.